A Standard seat on the Claude Team plan costs $25 per member per month when billed monthly, or $20 per member per month when billed annually. Both figures are prices for US customers and exclude applicable taxes. Pricing, currency and tax handling vary by region, and claude.ai/upgrade shows the current pricing for a given location. Prices and plans are subject to change at Anthropic's discretion.